After a failed run, a seed supplier's onboarding script has to decide what state it left behind in the Slack channel that it was preparing for Claude.

The Claude Tag API, in beta for Claude Enterprise organizations only, has two failures that the script should tell apart. If the API refuses any value in the `settings` object, such as an archived environment that returns `400`, it stores none of the request's settings. A channel that the request set up still stays set up, so the script corrects the value and sends the full set through Update Slack Channel.

The second case is a `409` conflict error, which can occur when another change is made while the request runs. It usually means that no setting was stored, but not always, so the script reads the channel's settings before deciding what to resend.